Three book lookups went out from a library's reading-list agent, and the PHP code that searches the catalogue now has an answer for the second one. How does the agent learn which request that answer belongs to? In Claude Managed Agents (beta namespace of the PHP SDK), a request for a tool that your own code runs arrives as an `agent.custom_tool_use` event. The reply is a `user.custom_tool_result` event, tied to the request by the key `'customToolUseID'`, spelled in camelCase and set to the request's `$event->id`.

```php
// $event is the agent.custom_tool_use event
$client->beta->sessions->events->send(
    $session->id,
    events: [[
        'type' => 'user.custom_tool_result',
        'customToolUseID' => $event->id,
        'content' => [['type' => 'text', 'text' => 'Two copies on the shelf.']],
    ]],
);
```

Check the event's `evaluated_permission` before any of this. An `ask` needs confirmation before the catalogue search runs, and a `deny` is never run or answered.